**Q: Our IT group won't hook anything up for months, but we do get nightly CSV dumps. A colleague says most of Claude for Manufacturing would run on those alone. Is that true?**

Your colleague is right. Eleven of the twelve atomic skills in Claude for Manufacturing work with no connectors at all, and a folder of CSVs runs them. The plugin's README describes scheduled exports as "the designed path, not a fallback". Connectors make the data fresher, but they are never mandatory for those eleven skills.

One skill is the exception: `design-space-explore` generates CAD variants, so it needs a live CAD connection and cannot run from exported files.